`error.details.error_code` is the field of the response body where the Update Plugin endpoint of the Claude Enterprise Plugins API reports its specific errors. The codes with HTTP status 400 are `cmek_key_disabled`, `cmek_key_network_blocked` and `scan_failed`. The code with status 403 is `sandbox_egress_restricted`. The codes with status 409 are `scan_pending` and `skill_name_taken`. The endpoint, `POST /v1/organizations/plugins/{plugin_id}`, can also return the general HTTP errors.